Picture a developer who would ship a prompt change for a modest gain, while the eval of their Claude-powered app has a noise floor (paired-difference confidence interval half-width) wider than that gain. Rounds of tuning could never prove such a win. Running more reps, enlarging the case set or moving to a finer-grained metric before starting spares five wasted rounds. The number that exposes the problem in `/claude-api hillclimb` is the smallest improvement the developer would act on, which is set beside the noise floor before round 1.